**Q: I just want a spreadsheet of who was invited and whose role changed in our Claude Desktop org. Do I really have to enable the Compliance API and generate a key for that?**

You don't. A member with the Owner or Primary Owner role can export the organization's audit logs straight from the Enterprise Admin Console, with the **Compliance API** switch off and no API key. The export is a zipped CSV file of events such as invitations, role changes, and group changes. Start it from **Organization settings > Desktop 3P > Telemetry & updates** with **Export logs** under **Compliance**. The file does skip some administrator changes, including new API keys and saves of the Claude Desktop configuration and permission policies.